**What comes back after archiving an agent**

When a Managed Agents agent is archived through the Claude API, the response body is the agent itself. The documented example with status 200 shows a JSON object that carries `"type": "agent"` along with an ID such as `agent_011CZkYpogX7uDKUyvBTophP`. Code that handles the result of the beta Archive Agent call (`POST /v1/agents/{agent_id}/archive`) therefore works with an object of the type `BetaManagedAgentsAgent`.